# Troubleshooting: the first turn still waits with `CLAUDE_CODE_MCP_STARTUP_WAIT_MS` at `0`

**Applies to:** Claude Agent SDK sessions that use MCP (Model Context Protocol) servers.

**Symptom.** You set `CLAUDE_CODE_MCP_STARTUP_WAIT_MS: "0"` in the `env` option, and the first turn still pauses for a server.

**What the variable controls.** It gives the number of milliseconds that the first turn may wait for stdio, HTTP and SSE servers that are still connecting, wherever they were configured. A value of `"5000"` allows up to five seconds, and `0` skips the wait.

**Check the version first.** The variable needs Claude Code v2.1.274 or later.

**Check for the three waits that ignore the value.** Each of these remains in force at any setting, zero included:

1. The server that provides your `permissionPromptToolName` tool gets up to `MCP_TIMEOUT`, which is 30 seconds by default.
2. An in-process SDK server, meaning one that runs inside your application, gets up to `MCP_TIMEOUT` for each connect attempt.
3. A named server that is still connecting gets at least up to 2 seconds, so any number under `2000` leaves its wait unchanged.

**Find out whether a server is named.** Look in these places:

- `allowedTools`, for any entry such as `mcp__github__list_issues` or `mcp__github__*`.
- `permissions.allow` rules in the `settings` option, for the same kind of entry.
- `mcp_tool` hooks. Such a hook names the server it calls when it is configured on a prompt-submission, tool-use, permission, subagent, task, elicitation or worktree event.

Naming had no effect on the first-turn wait before v2.1.284, so a short pause that appears after upgrading to that version can come from an existing entry in one of these places.